**Q: Shortest way to get just the new characters from a Claude stream with `@anthropic-ai/sdk`? I don't care about the other events.**

Attach a `text` listener to the stream. The Anthropic TypeScript SDK fires the `text` event with the delta string alone, meaning the piece of text that just arrived:

```typescript
const stream = client.messages.stream({
  model: "claude-opus-5-6",
  max_tokens: 64000,
  messages: [{ role: "user", content: "Name three rivers" }],
});

stream.on("text", (delta) => process.stdout.write(delta));
await stream.finalMessage();
```

The longer route is to iterate with `for await`, keep the `content_block_delta` events, check that `event.delta.type` is `text_delta`, and read `event.delta.text`. With `stream.on("text", ...)` you skip writing that filter yourself.